# Design note: adding a second server URL to a connector that transfers files

**Context.** Our Claude connector uses file transfers, the experimental feature that lets MCP tools receive files from Claude and return files to it. Every user connects to one URL today. We want a second regional endpoint with its own download storage.

**URL model.** We considered a **URL pattern**, where each customer enters their own address. Claude doesn't transfer files for a listing set up that way. A Connectors Directory listing needs either one URL for every user or a fixed set under **Multiple URLs**, so we will use **Multiple URLs** with two entries.

**Interruption.** Anthropic's approval of our file hosts covers only the server URLs on the listing when the approval was given. Once we add the second URL, the hosts show as **Paused** and Claude stops transferring files. The release owner clicks **Request a review** under **File hosts** right after the change, to have the hosts approved for the new URL.

**New hosts.** Someone who can manage the listing opens the connector at claude.ai/directory/manage, selects **Settings**, clicks **Add hosts** (**+**) under **File hosts**, enters the names, and clicks **Submit for review**. If the portal says that requests aren't available for our organization, we send the listing's name and hosts to `directory@anthropic.com`.

**Proof of control.** Anthropic must be able to confirm that we control each host:

- For a host on the MCP server's domain, the request alone suffices.
- For our second domain, our own website or documentation has to show that it is ours.
- For `*.downloads.example.com`, we must own the domain and control every name under it. The bare name `downloads.example.com` gets its own entry if we serve from it.